The "Model Context Protocol" module of the Claude Academy course "Building with the Claude API" teaches the Model Context Protocol, abbreviated MCP. It starts with an introduction, a lesson on MCP clients and a project setup. From there it covers defining tools with MCP, the server inspector and implementing a client. The remaining lessons are defining resources, accessing resources, defining prompts and using prompts in the client. A quiz on the Model Context Protocol ends the module.